**IDC Quanta in Claude: retrieval only, no changes to my account?**

Correct. IDC Quanta, the connector in the Claude marketplace that links Claude to IDC's research library, does not create, edit or delete anything in a user's account. Its listing states that it only retrieves content.

There is a second limit on that retrieval: it covers entitled IDC content, meaning the IDC material that the user is entitled to. The listing describes a library built from 60+ years of market intelligence and more than 15 billion data points, but the connector brings back only the part of it that falls within the user's entitlement.